Prompts for a trivia-night question generator took months to tune, and its developer worries that switching to zero retention with a company-owned bucket will mean retuning them, renegotiating throughput, and paying a new fee to Anthropic.

None of the three follows from Enterprise Frontier Safeguards (EFS), the beta Zero Data Retention offering on Claude Platform for eligible organizations. EFS leaves model behavior unchanged, so it gives no reason to retune. Rate limits and API pricing stay as they were, and Anthropic doesn't charge for EFS.

The cost to plan for appears on the cloud invoice. EFS writes Sealed Safety Data (encrypted prompts, responses, and model reasoning) to the company's bucket, and the cloud provider bills for that storage as usual. The billing includes reads, writes, and data egress.